**Q: Which host and path do I hit for Claude Platform on AWS, and how do they differ from Bedrock's?**

Send requests to `aws-external-anthropic.{region}.api.aws`, using Claude API paths of the form `/v1/{endpoint}`. Amazon Bedrock has two Claude integrations, each with its own host and format:

| Offering | Base URL | API format |
| --- | --- | --- |
| Claude Platform on AWS | `aws-external-anthropic.{region}.api.aws` | Claude API (`/v1/{endpoint}`) |
| Bedrock `bedrock-mantle` | `bedrock-mantle.{region}.api.aws` | Messages API at `/anthropic/v1/messages` |
| Bedrock `bedrock-runtime` | `bedrock-runtime.{region}.amazonaws.com` | Converse / InvokeModel |

Replace `{region}` with your AWS region. When coming from `bedrock-mantle`, drop the `/anthropic` path prefix as well as changing the host. When coming from `bedrock-runtime`, the domain suffix changes from `amazonaws.com` to `api.aws` and the API format itself is different.